**Q: How many weird inputs belong in my eval set? We get the occasional scanned report, and I'm tempted to load up on them to stress-test Claude.**

Match their share in production. Claude Academy's Introduction to Evals course calls an unusual input that production still sends, such as a scanned report, an edge case, and it says to stratify them. Stratifying means giving each kind of edge case about the same share of your cases as it has in real traffic. If scanned reports are 5% of what arrives, make them about 5% of the set.

This follows from the course's main principle for designing cases, each of which is an input paired with its expected answer: the overall mix should look like what production sends you.